Before sitting down for the onboarding interview, a legal operations manager wants to know what the finished write-up will cover, so he can gather the right colleagues and files.

The write-up is the AI Governance Practice Profile, which the cold-start-interview skill of the `ai-governance-legal` plugin (in Anthropic's claude-for-legal repository) produces from a fixed template. That template has seven sections, in this order:

1. Company profile
2. Use case registry
3. Impact assessment house style
4. Vendor AI governance
5. AI policy commitments
6. Governance team and escalation
7. Seed documents

Reading down the list, he can see that he will need a description of the company, its positions on AI uses and vendor terms, its assessment habits, its written policy, its approval chain and the locations of the documents Claude reads during setup.